`managed_agents/example_data/orchestrate` is a directory in the GitHub repository anthropics/claude-cookbooks. It holds a self-contained mock of a maintainer workflow in which an issue is driven all the way to a merged pull request (PR). The directory is example data for `CMA_orchestrate_issue_to_pr.py`, a cookbook for Claude Managed Agents, Anthropic's hosted runtime for stateful, tool-using agents. When the cookbook runs, it zips the directory and hands it to the agent.